Reconstructing API output from typed properties loses any data the current SDK version doesn't model, so the raw data is what should travel into a follow-up request. Similar care applies to other values: the API can read `null` differently from a missing key, so omission means leaving the key out; an empty list must not be treated as absent; and hand-written helpers make a copy before altering any list or map the caller supplied. Contributors to `anthropic-sdk-typescript` are given these rules in its `CLAUDE.md`.